**So at the Optimized level in Anthropic's code modernization playbook, modernization is still a scheduled project and people handle the regulatory changes by hand, correct?**

Neither part fits. In the example maturity model in Anthropic's code modernization playbook, the Optimized level has modernization running continuously in the background, through work such as removing dead code, optimizing queries and refactoring to modern frameworks. When regulations change, AI generates the compliance updates automatically. The playbook divides the labor at this highest level so that humans focus on strategy while AI handles routine transformations. Annual projects belong to a lower level of the model, Planned.